When a regulation introduces a requirement that none of a company's policies cover, writing a new policy is only one of three routes. A new policy can be drafted, with whoever owns the closest topic as its suggested owner. The requirement can instead become a new section of an existing related policy. Or the team can determine that no policy is needed because the matter is one-off compliance rather than ongoing. These choices are listed apart from the other gaps, under "New policy needed", by the `policy-diff` skill in the regulatory-legal plugin of Anthropic's claude-for-legal repository.